A journalist writing about AI in cyber defense wants a founder's own explanation of why a startup picked one model provider, and whether the cloud hosting mattered as well as the model.

Shachar Hirshberg, co-founder and CEO of Artemis, gives three reasons in Anthropic's case study of the cybersecurity startup. In his words: "The depth of Claude's reasoning capability, combined with Anthropic's commitment to safety and the enterprise trust of Amazon Bedrock, has been a fundamental piece in how we designed Artemis' platform." The three factors are thus the model's reasoning, Anthropic's stance on safety, and Amazon Bedrock, through which Claude is offered on AWS infrastructure. The journalist should attribute the statement to Hirshberg as his account of Artemis's design.